**A user attached a Word document in claude.ai, but downloading it through the Compliance API gave me text. How do I get the real file?**

For that attachment, the original is not available through the API. claude.ai stores some chat attachments as extracted text, which happens with some Word, PowerPoint, and PDF uploads. When an attachment was stored that way, the file content endpoint of Anthropic's Compliance API returns the extracted text, and the Compliance API does not include the original file.

This affects some uploads in those formats and is not a rule for all of them. Build your export code so that it doesn't assume the content it receives matches the format the user uploaded, because a Word, PowerPoint, or PDF attachment may arrive as text.